**Delivering Claude Code policy as files on disk**

When an organization wants its Claude Code plugin policy to live in a file on each machine, the administrator writes the settings and puts them at the platform's system path under the name `managed-settings.json`. If the policy needs more than one file, such as when it is split across teams, extra files can go in a drop-in directory alongside the main file. That directory is named `managed-settings.d/`.